Version 6.0 is the oldest .NET SDK that meets the stated requirement for Anthropic's C# language server plugin for Claude Code, and later versions also qualify. A developer with an earlier SDK can follow the README's ".NET SDK Download" link, https://dotnet.microsoft.com/download, to get a newer one. The plugin that sets this minimum is csharp-lsp, kept in the `/plugins` folder of claude-plugins-official.